When several runs upload to Claude Platform's Plugins API with one shared API key, they all have the same `api_key_id`, so that ID cannot say which run stored a given plugin or version. The ID is no help either if you never learned it. In both situations you need a value that is distinct for each build and can be read back from the stored version. Put that value in `release_notes` when you upload, then check the version's `release_notes` against it after a failure.